A newsletter editor's research helper takes a list of article links, summarizes each one, and sometimes looks for a couple more sources on the topic. Its developer is about to set up a fleet of headless browsers to do the reading.

That is more machinery than the job needs. On Claude Platform, the web fetch tool suits reading pages that Claude can be pointed to, and the web search tool suits finding sources on the web. Both are lighter than the browser use tool because they are server tools: the API runs them, and there is no browser to operate.

The browser use tool (`browser_toolset_20260801`) requires the application to run a browser and execute every call itself. It earns that effort when a task means acting on webpages or when pages build their content with JavaScript. Plain article reading is covered by web fetch and web search.